**`--debug` as a check on custom headers**

`--debug` is a global flag of the `ant` CLI that prints the full HTTP request and response to stderr, which reveals the headers a command sends to the Claude API. It is useful after setting `ANTHROPIC_CUSTOM_HEADERS` (latest version of `ant` required), for instance because a proxy or gateway in the path insists on a header of its own.

```bash
ANTHROPIC_CUSTOM_HEADERS="X-Team: docs" ant --debug models list
```

On Claude Models on Google Cloud (Anthropic managed), the CLI ignores that variable, so custom headers can't be used there.